Adding, cancelling and rescheduling events, changing an RSVP, fetching event details and adding a video conference each match a tool name in one Claude marketplace listing:

```
add_event
cancel_event
reschedule_event
change_rsvp
get_event_details
add_video_conference
get_pending_changes
apply_changes
```

The last two names in that list refer to pending changes and to applying changes. All eight tools belong to Reclaim.ai, the scheduling listing for personal and work calendars.